Sam builds mobile games alone on a Pro plan and wants a mentor to read a Claude Code debugging session. He looks for a way to limit the link to teammates and wonders what happens if the mentor forwards it to someone else.

On Max, Ultra and Pro plans, a shared Claude Code cloud or Remote Control session has two visibility options: **Private** and **Public**. The **Team** option belongs to Enterprise and Team plans. With **Public**, anyone who has the link and is signed in to claude.ai may be able to open the session, so a forwarded link may work for whoever receives it. The mentor also has to be signed in to claude.ai to read it.

Sam should check the session before choosing **Public**, and set it back to **Private** once the mentor has finished reading.